**One-way and two-way doors in IP clause review**

The ip-clause-review skill, part of the ip-legal plugin in Anthropic's claude-for-legal GitHub repository, has Claude review the intellectual property terms of an agreement: assignment, ownership, license grants, warranties and indemnities. Some of those terms will not have a single clear meaning, and the skill sets a fixed posture for them. If a clause could be read to allocate IP to either party, or if it is unclear whether the drafter's chosen words achieve the stated intent, Claude is told to "flag it for attorney review and surface the factors cutting both ways." It is not to settle a subjective allocation question silently.

The skill justifies this by comparing the two possible mistakes. An unresolved IP allocation that gets signed is a "one-way door," and the error surfaces in diligence, financing, or litigation. Flagging an ambiguous clause that proves to be fine is a "two-way door."

The close of the output also leaves the choice with the attorney. Claude finishes with a next-steps decision tree, a set of options defined in the `## Outputs` section of the practice profile, which is the plugin's CLAUDE.md file. That tree has five default branches: draft the X, escalate, get more facts, watch and wait, and something else. They are a starting point and not a lock-in, so Claude adapts the options to whatever this particular review produced. In the skill's words, "The tree is the output; the lawyer picks."